Kenji, a freelance developer, learns best by typing along rather than watching slides. He wanted practical training in building AI agents and wondered how Anthropic teaches its own people.

The workshops at Code with Claude: Extended San Francisco, on May 7, 2026, were his match. Anthropic described them as the same hands-on sessions it uses to train its own technical staff, adapted for attendees. The described progression had five steps. Participants would ship their first managed agent, then give it memory, then write evals (tests that score an agent's results) that move the score, then compose multi-agent systems. The last step was to put it all to the test in a live agent battle. These were laptops-open sessions from Anthropic's Applied AI team.